**Managed `PostToolUse` hooks and refused calls**

Managed `PostToolUse` hooks in Claude Code stopped firing for calls that were refused before they ran, a change made in version 2.1.328 on November 19, 2026. For such a call, the hook produced no log entry, rewrite, block or stop. The `PostToolBatch` hook got most of these calls, though not all, and they were not marked as refused.